At a small agency, the person who handles tooling has been asked to connect Claude to the team's Google, Meta and TikTok advertising. He expects to find, install and look after three different integrations, one per platform, and asks whether a single one could do the job.

Markifact's listing in the Claude marketplace presents its plugin, Ads by Markifact, as the single option. An ads MCP here means a connection that links Claude to an advertising platform, and the listing describes the plugin as "One ads MCP in place of a separate Google Ads MCP, Meta Ads MCP and TikTok Ads MCP". By that description, he would add Ads by Markifact to Claude once instead of setting up three platform-specific MCPs. The same plugin also reaches LinkedIn Ads, Microsoft Ads and 50+ platforms.